`https://mcp.example.com/tickets` has the right URL shape, while `https://mcp.example.com/tickets?team=support` does not, because it includes a query. A `%` or a scheme other than `https` also rules a URL out, and the transport has to be streamable HTTP. Add the latest release across all servers and an API client aimed at your server. These are among the requirements for workload authorization grants (beta, per-agent OAuth tokens) in self-hosted Claude Managed Agents, a product for which your Anthropic account team takes access requests.